**Getting the iMessage plugin into every project**

To have Claude Code's iMessage channel available no matter which project you open, install it at user scope. The install panel labels that choice **Install for you (user scope)**, and the line `Plugin is now active.` tells you the process is complete. The channel is in research preview, works on macOS, and needs Bun. You reach the panel from inside Claude Code, after starting `claude`, by entering the install command at its prompt:

```
/plugin install imessage@claude-plugins-official
```